**Q: A teammate just handed me a ticket that says "gallery view broken" in our Zoom Meeting SDK Web app, and I'm new to this. What should I find out before I change anything?**

Get three answers first. They are the diagnostic questions in the "Web: SharedArrayBuffer and Gallery View" reference of the partner-built Zoom plugin for Claude:

1. Does the app use Client View, which the reference pairs with CDN, or Component View, which it pairs with npm?
2. Is the app served over HTTPS?
3. Does the browser report `crossOriginIsolated === true`?

The third question checks cross-origin isolation directly. The reference names missing cross-origin isolation as the cause of many Meeting SDK Web issues that mention gallery view or performance.